**When application code reads the advisor's text**

Logging or parsing the advice that the beta advisor tool returns needs a second look before an advisor upgrade, because a Claude Fable 5.2 advisor delivers its advice in encrypted form. Model compatibility is no obstacle to the upgrade: whichever executor (the model receiving the advice) an application runs now can remain in place. All executor models accept the advisor `model` value `claude-fable-5-2`.